**Q: New to Claude Managed Agents here. If my user types a second message while the agent is still working on the first, do I have to hold it until the agent replies?**

You can send it right away. A Managed Agents session accepts events while its state is `running` or `idle`. They queue up and get processed in order, so waiting for a response isn't necessary.

Two situations differ, and in both the session accepts only settle events. The first is a session waiting on your client, shown by `stop_reason: requires_action`, where a `user.message` gets a 400 unless the session has async tools. The second is a session paused at its budget (`budget_reached`), which resumes once you change or remove the budget.